**Q: What's the Corporate Development tear sheet in S&P Global's plugin for, and how long does it run?**

It is a target evaluation profile for an internal corporate development (Corp Dev) team that is assessing a potential acquisition. The definition lives in the Corporate Development reference file, `corp-dev.md`, of the tear-sheet skill in the S&P Global plugin, which is part of Anthropic's financial-services GitHub repository. A tear sheet in this plugin is a short, formatted company profile produced as a Word document.

The default length is 1-2 pages. The reference's reasoning is that Corp Dev teams are comfortable with denser profiles and won't penalize a second page, provided the content on it is substantive.